Drill-like work for below-level students, paired with richer texts or prompts for at-level and above-level students, is a split that Claude is told to avoid when differentiating an English language arts lesson. The aim is to keep the Below tier engaged, so one text and one essential question are shared by all tiers, and it is the supports that differ rather than the tasks. The instruction appears under rule R2 of the ELA reference in Anthropic's `k12-lesson-differentiation` skill.